A business sponsor wants an AI agent in production sooner and proposes hiring two more developers.

More coding capacity may not be what shortens the schedule. In the experience of Anthropic's forward deployed engineering (FDE) team, the build itself is rarely the long pole, meaning the part that sets the overall timeline. The long poles are environment setup, system access, expert availability, scope definition, and sign-off.

The FDE team says teams shorten the timeline in three ways. They check technical readiness before kickoff. They name subject matter experts (SMEs) who have time actually allocated to the work. And they agree acceptance criteria, the bar the agent must meet, with the approvers up front. Before adding developers, the sponsor can ask whether each of those three has been done.